**A long eval that ends early**

An eval expected to take 90 minutes can be halted at the half-hour mark when it is sent to the background with no time limit specified, because such `Bash` commands may be stopped after 30 minutes. Issuing the identical command again resumes the run. To avoid the interruption in a `/claude-api hillclimb` round on a Claude-powered app, give the call a limit that spans the full eval, normally at most 7200000 ms, through the `timeout` parameter.